Locations such as `notes.md`, `/a//b` and `/a/../b` are not valid places for a memory in a Claude API memory store. The first lacks the leading `/`, the second has an empty segment, and the third uses `..`, which is forbidden as a segment just as `.` is. A valid location also has 1 to 20 segments, a minimum length of 2 and no more than 1,024 bytes. These limits, along with the pattern `^(/[^/ ]+)+$`, define the `path` parameter of the beta Create a Memory endpoint.